**String types in the Zoom Video SDK command channel**

The Zoom Video SDK command channel uses a different string type on each platform. On Linux, strings are `const char*` in UTF-8; on Windows, they are `const wchar_t*` wide strings. The partner-built Zoom plugin in Anthropic's knowledge-work-plugins repository calls this out under "Key differences from Windows", and its Linux `CommandHandler` class declares its receive method with the narrow type:

```cpp
void OnCommandReceived(IZoomVideoSDKUser* sender, const char* command);
```